Ravi's Claude Code mod forwards lint findings to helper agents. After he pressed Esc, one subagent got its message while another subagent and a teammate got nothing.

The difference lies in who the recipient is. Once the user interrupts a turn, `$.session.send` in the mods API still delivers to a subagent that is running. Sending to a subagent that finished is refused, and so is sending to an agent team teammate. Both refusals resolve:

```javascript
// Finished subagent; <id> is its id
{ isDelivered: false, reason: 'Agent "<id>" was not resumed: <reason>.' }

// Agent team teammate; <name> is its name
{ isDelivered: false, reason: 'Teammate "<name>" was not messaged: <reason>.' }
```

After an interruption, `<reason>` is `the session was stopped and nobody has sent input since`. Ravi's mod should look for that string and resend from a `turn.complete` hook. This behavior requires Claude Code v2.1.304 or later.